**Which Skill field names should I search-and-replace when leaving the `skills-2025-10-02` beta of the Claude Skills API?**

Two, and both change more than their spelling.

The Skill's label goes from `display_title` to `display_name`. The beta field holds up to 64 characters and is unique per workspace. The current field holds up to 255 characters, is not unique, and is derived from the `name` in `SKILL.md` when you omit it.

The pointer to the newest version goes from `latest_version` to `latest_version_id`. The old value is an epoch-microsecond string such as `"1759178010641129"`, while the new value is a version ID such as `"skver_01AbCdEfGhIjKlMnOpQrStUv"`. After renaming, check any code that relies on labels being unique or on the version value being a timestamp.